**Q: Our bootstrap server sends a Private Service Connect URL to Claude Desktop, but the app ignores it. Why?**

Origin pinning is the first thing to check. In Claude Desktop on 3P (third-party inference) with Google Cloud's Agent Platform, formerly Vertex AI, the key for that endpoint, `inferenceVertexBaseUrl`, is origin-pinned. A URL that a bootstrap server delivers must share the origin of `bootstrapUrl`, or Claude Desktop drops it.

The limit is lifted when `bootstrapOidc` is set. It also does not apply to a value set in an MDM profile, the local configuration file or the Enterprise Admin Console, so you can move the key to one of those. A bootstrap-delivered value for this key also waits for user approval by default, unless machine-scoped device management set the server's address.